A toy manufacturer's developer wrote a browser extension that warns designers before they upload prototype drawings to claude.ai. Designers click past the warning, and the drawings go through.

A file check moves the decision to a server that the company runs. File checks are part of Inference hooks: when a member uploads a covered file on claude.ai, Anthropic sends its details to the organization's AI security server, and that server allows or denies the upload before the file is stored or reaches Claude. The developer's rule would live on the server rather than in the browser.

Availability needs confirming first. File checks are in beta for Claude Enterprise organizations, and some of those can't use them, such as organizations on a HIPAA-ready Enterprise plan. They also cover only some uploads on claude.ai, so a determined member can still get around them.